Clinical Insights, a feature of Elation Health's electronic health record (EHR) for primary care, targets the administrative burden of chart review. Before each visit, clinicians have to read dense, longitudinal patient charts and stitch together notes, labs, vitals, medications and problem lists to reconstruct the patient's health story. That preparation cuts into time for patient care, particularly for complex patients whose multiple conditions have been managed over years.